**Surely I have to paste my Claude key into the C# code somewhere while developing on my laptop?**

You don't, and you shouldn't hardcode one. In the Anthropic C# SDK, an `AnthropicClient` constructed with no options resolves its credentials from the environment:

```csharp
using Anthropic;

AnthropicClient client = new();
```

It can use the `ANTHROPIC_API_KEY` environment variable, the `ANTHROPIC_AUTH_TOKEN` environment variable, or a profile created by running `ant auth login`. This no-options form is the preferred one for local development, since no key appears in your code. If you rely on the login profile, leave the client's `ApiKey` property alone: setting it, even to null, stops the client from reading that profile.